**Worked example: one question, one MongoDB query, one tool result**

A `notes` collection in MongoDB Atlas holds three notes, two tagged `todo` and one tagged `idea`. A Claude Managed Agent should list the `todo` notes without holding the database credential. The code uses the Anthropic Python SDK's beta surface.

**Declare the tool.** `client.beta.agents.create(name=..., model=..., system=..., tools=[...])` creates the agent and also accepts an optional `metadata` dict. This entry goes in `tools`:

```python
{"type": "custom",
 "name": "find_notes",
 "description": "Return stored notes, optionally filtered by tag (e.g. 'todo', 'idea').",
 "input_schema": {"type": "object",
                  "properties": {"tag": {"type": "string"}},
                  "required": []}}
```

**Ask the question.** With a session created for that agent, enter `with client.beta.sessions.events.stream(session.id) as stream:`, send the message inside the block, and iterate over `stream`:

```python
client.beta.sessions.events.send(
    session_id=session.id,
    events=[{"type": "user.message",
             "content": [{"type": "text", "text": "List every note tagged 'todo'."}]}],
)
```

**Run the query.** When the agent calls `find_notes`, an `agent.custom_tool_use` event arrives and the session pauses with `requires_action`. For the input `{"tag": "todo"}`, the application's own process queries with pymongo and finds two notes.

**Return the result.** Here `event_id` is the ID of the `agent.custom_tool_use` event and `result` is the dict of notes:

```python
client.beta.sessions.events.send(
    session_id=session.id,
    events=[{"type": "user.custom_tool_result",
             "custom_tool_use_id": event_id,
             "content": [{"type": "text", "text": json.dumps(result)}]}],
)
```

Questions and tool results travel through the same `events.send` call. They differ in the event `type`, and the result adds `custom_tool_use_id`.